**Is Claude Cowork desktop-only?**

*A colleague told me Cowork only exists in the desktop app. I spend half my week away from my laptop and would like to use it from a browser or my phone. Am I out of luck?*

Your colleague has only part of the picture. Cowork is a workspace in Claude, and it is available in the Claude Desktop app. It is also available on web and mobile through remote sessions. The condition to watch is your plan: check whether remote sessions are available for it before you count on using Cowork from a browser or a phone.